# A planning conversation: four hundred supplier manuals and one Claude Managed Agents session

*Ines needs the warranty terms pulled from about four hundred product manuals. Tomas has built on Claude Managed Agents before.*

**Ines:** Can one agent config cope with that many documents?

**Tomas:** That is a case for dynamic workflows, which let a job use more than one agent. They suit work with many pieces: reviewing hundreds of documents, cross-checking many sources, or repeating one step across many items. You add this to the agent config:

```
multiagent: {type: "multiagent_20261001", workflows: {type: "enabled"}}
```

**Ines:** Is that all?

**Tomas:** Two more things. The system prompt needs a line that says which kinds of tasks call for a workflow run. And the session needs a budget, because each agent in a run consumes tokens.

**Ines:** So I shouldn't enable it everywhere.

**Tomas:** No. Leave it off for simple jobs, and whenever you have to keep the agent's cost down.

**Ines:** How do the manuals reach the sandbox?

**Tomas:** Upload them with the Files API, then attach each as `{type: "file", file_id, mount_path}`. They mount read-only. Had they been kept in GitHub, a `github_repository` resource would put the repository on disk from its URL, with `mount_path` and `checkout` as options and the token given at session setup.

**Ines:** And how does the harness know the work is done properly?

**Tomas:** Through an outcome rubric, the list of criteria it grades against. Each criterion should be explicit and gradeable independently. Compare "a good report" with "a CSV with a numeric `price` column per SKU". Yours might read "a CSV with one row per manual and a numeric warranty-months column".